**`history.md` in the ip-legal matter-workspace skill**

`history.md` is the append-only event log kept for each client matter by the ip-legal plugin's matter-workspace skill in Anthropic's claude-for-legal repository. The most recent entry goes at the top. The file is seeded with a dated "Matter opened" entry that notes intake completion, the slug, the active status, and any initial context worth preserving beyond matter.md:

```markdown
# History: [Client] — [short description]

Append-only event log. Most recent at top.

---

## [YYYY-MM-DD] — Matter opened

Intake completed. Slug: `[slug]`. Status: active.
```